An IT operations specialist on Windows uses Claude Code through Foundry and notices, after updating, that PowerShell commands begin sooner. He's tracking down an unrelated oddity and wants to rule the change out by switching it off.

Claude Code 2.1.346 improved how soon PowerShell commands start on Windows. The improvement applies on Bedrock, Vertex and Foundry, and also when telemetry is off. His Foundry setup is one of those cases.

An environment variable turns it off:

```
CLAUDE_CODE_DISABLE_SHELL_HEAD_START=1
```

He can set that variable to `1`, repeat his test, and compare the results. A colleague on Windows who runs Claude Code with telemetry off gets the same earlier start and can disable it with the same variable.